Suppose a Model Context Protocol (MCP) elicitation form asks for one favorite color, labels the choices Red, Green and Blue, and uses hex codes as the values. Under schema version 2026-07-28, the field is a string with its options in `oneOf`:

```json
{
  "type": "string",
  "title": "Color Selection",
  "description": "Choose your favorite color",
  "oneOf": [
    { "const": "#FF0000", "title": "Red" },
    { "const": "#00FF00", "title": "Green" },
    { "const": "#0000FF", "title": "Blue" }
  ],
  "default": "#FF0000"
}
```

Here `const` carries each value and `title` carries each display label. The field follows `TitledSingleSelectEnumSchema`.